The forward-looking disclosure template in the SEC compliance checklist of Anthropic's Claude for Financial Advisors plugin is one sentence: "Projections and forward-looking statements are hypothetical in nature, do not reflect actual results, and are not guarantees of future results." It is one of five templates in the checklist's disclosures library, which firms adapt to their approved language. The checklist captures the rules as of July 2026.